# Timing questions from customers who hold their own EFS bucket

Support staff at a company that builds on Claude Platform may hear these questions from a customer whose own Amazon S3 or Google Cloud Storage bucket is connected under Enterprise Frontier Safeguards (EFS). A Safety Case is an EFS item that arrives in the bucket and has a response period. The answers are written from the company's side.

**"How will we find out that a Safety Case exists?"**
Through alerts for new files, which you set up yourself. Anthropic doesn't send you a notification about a Safety Case.

**"Can you answer it for us if we're busy?"**
No. We can't respond on your behalf. Your answer takes the form of a response file. If your bucket is on Google Cloud Storage, that file goes in your own folders.

**"How long do we have?"**
Each Safety Case comes with a response period of 7 days.

**"Our reviewer is away for most of that week. What should we do?"**
Tell us that you need more time, and do it while the 7-day period is still running. The message comes to us, and it has to come before the period ends.

**"Requests went out a moment ago and the bucket shows nothing new. Is something broken?"**
Not necessarily. Objects don't always show up right away on either Amazon S3 or Google Cloud Storage, and some delay is expected.

The company should raise all of these points with the customer during setup, as part of explaining what to expect from a customer-held bucket.